When an advisor already has an open question to answer and Claude also needs to know which custodian accounts belong to a household, both questions are meant to arrive in one message. The question about accounts is not treated as a new one. It counts as the household question that the running skill, or workflow, already asks. This handling is set by `partials/rules/account-only-systems.md`, the file in Anthropic's Claude for Financial Advisors plugin for systems that know accounts, not households.